Advanced Workflows is the second category of agent workflows in the Building Effective Agents Cookbook, following Basic Building Blocks. It contains two entries, Orchestrator-Subagents and Evaluator-Optimizer. The cookbook, kept in `patterns/agents` of the `anthropics/claude-cookbooks` GitHub repository, offers minimal example implementations of workflows discussed in the blog post "Building Effective Agents".